**`idp_hint=claude` as a signal of the person's choice**

The parameter `idp_hint=claude` appears in Claude's request to a connector's authorization server when the person clicked **Continue with Claude** in Claude's dialog box. It asks the developer to sign the person in with Claude and skip the login form. Choosing **Use a different login** leaves it out. Signing in with Claude is in beta, so parameters can change. Below, `CLAUDE_CLIENT_ID` is the client ID the server uses for Claude, not the OAuth app's client ID:

```text
https://auth.example.com/authorize?response_type=code&client_id=CLAUDE_CLIENT_ID&...&idp_hint=claude
```